**Create RBAC Group endpoint (Claude API)**

Create RBAC Group is the Claude API operation at `POST /v1/organizations/rbac_groups`. A successful call adds a new RBAC Group to the Claude Enterprise tenant and returns an `RBACGroup` object describing it. The operation belongs to the RBAC Groups API, which is available to Claude Enterprise organizations only, so an organization that is not on Claude Enterprise cannot use it.